**Encryption key** is the Claude Console setting that attaches your customer-managed key to a workspace using Enterprise Frontier Safeguards (EFS), a beta feature on Claude Models on Google Cloud (Anthropic managed). Select the key there to encrypt the workspace's data with your own key. Attaching a key is permanent, so read the limitations of customer-managed keys before you save or create the workspace.